**Customizing the /ask-the-company skill**

The `/ask-the-company` skill in Claude Cowork answers engineers' questions across internal systems, and you tailor it by talking with Claude. Four things can be layered in:

- Which spaces and repos to search first
- The "I'm not sure" threshold
- The tone
- The systems that are off-limits

A few minutes of conversation is enough for the skill to reflect your stack from then on.